**One install for every repository**

Freelancer Oren juggles six client repositories. He wants to message Claude Code from Telegram or Discord no matter which project he has open, without repeating the install each time.

Both platforms are available as Claude Code channel plugins. Channels, in research preview, are MCP servers that push events into a running session, and each supported plugin requires Bun. Oren runs `claude` in his terminal and pastes the command for the platform he wants at the Claude Code prompt:

```
/plugin install telegram@claude-plugins-official
```

```
/plugin install discord@claude-plugins-official
```

A panel opens. Selecting **Install for you (user scope)** makes the plugin available in all his projects. The install is finished when `Plugin is now active.` appears. Configuring the bot token and restarting Claude Code with the `--channels` flag come afterward.